**Streaming, replaying and de-duplicating messages with Claude Code's SDK**

Streaming partial messages from Claude Code's SDK uses the `--include-partial-messages` CLI flag, added in 1.0.109. Sending user messages back to stdout uses `--replay-user-messages`, which arrived in 1.0.86 together with UUID support on every SDK message. Defining custom tools as callbacks became possible in 1.0.94. For avoiding duplicate messages, Claude Code 2.0.5 later supplied `SDKUserMessageReplay.isReplay`.